An observatory's software group puts Claude Fable 5.1 to work in two places. One is an agent rewriting the telescope scheduler, where only the best result will do. The other answers night-shift operators' quick questions, where waiting is the main complaint.

A single model can serve both by varying effort, the `output_config.effort` value that sets how many tokens Claude spends. Claude Fable 5.1 accepts all five levels and starts at `high`, its default. `xhigh` and `max` are meant for the most capability-sensitive agentic and coding work, so the scheduler agent sends `output_config={"effort": "xhigh"}` in Python, along with a large `max_tokens`, which caps thinking and response text together.

`medium` and `low` are for routine or latency-sensitive work such as the operator questions. The group should step down only once its evals show that answer quality holds.